**Can Anthropic fix the wording on our connector's card for us? Also, we'd like our own disclaimer text there.**

Neither is possible. The detail card description for a connector in the Claude Connectors Directory is something you write yourself in the submission portal at claude.ai/directory/manage, and Anthropic can't edit it. Proofread it as you enter it, since submitting a connector also means agreeing to provide accurate descriptions.

The disclaimer is a separate piece of text shown on connector cards. It is general, and it can't be customized per partner, so your card carries the general wording and not a version of your own.